If a developer sets out to cut latency in a Claude-powered app, three consequences follow for the eval hill-climb. Each round the analyzer is directed at latency, the condition for stopping is stated in terms of latency, and the remaining recorded metrics, such as accuracy or cost, only have to avoid regressing outside noise. A different aim would reassign those roles. The single choice that fixes the primary target, the stopping metric and the guardrails is the hill-climb's goal.